Sofia organizes outdoor events and codes a little Python. She wants Claude to look up the weather and weigh it carefully before suggesting a city, all from one request definition.

Adaptive thinking combined with a tool does this on Claude Opus 5. Adaptive thinking means Claude decides when and how much to reason before answering. In the Python SDK, the tool is a dictionary with `name`, `description` and `input_schema`:

```python
import anthropic

client = anthropic.Anthropic()

weather_tool = {
    "name": "get_weather",
    "description": "Get the current weather for a city.",
    "input_schema": {
        "type": "object",
        "properties": {
            "city": {"type": "string", "description": "City name"}
        },
        "required": ["city"],
    },
}

response = client.messages.create(
    model="claude-opus-5",
    max_tokens=16000,
    thinking={"type": "adaptive", "display": "summarized"},
    output_config={"effort": "high"},
    tools=[weather_tool],
    messages=[{"role": "user", "content": "Which city suits an outdoor fair: Oakland or Sacramento?"}],
)
```

`"display": "summarized"` returns the reasoning text, and `effort` belongs inside `output_config`.